**Roll back, move forward or freeze a Plugin's served version**

Returning members to an older Plugin version, releasing a stored version that has not been served yet, and locking in the current version are all the same request in the Plugins API for Claude Enterprise organizations. Only the chosen ID differs: earlier, later, or the one served now. In each case an existing version is selected and pinned, and nothing new is added to the stored versions. The ID goes in `served_version_id` on Update Plugin, `POST /v1/organizations/plugins/{plugin_id}`.